**What kinds of plumbing bugs should I look for in code review that silently alter Claude's assistant turns?**

Check two places. The first is your serializer: one that discards block types it doesn't recognize, or that reorders, merges, or splits blocks, changes what came before every later block. The second is a hand-written stream parser, which can lose a thinking block that received no text. The stream helpers in the SDK keep that block.

Both matter on Claude models with preserved thinking, such as Claude Opus 5.6 and Claude Haiku 5.5, where an altered earlier message can invalidate later thinking, so that the Claude API request fails the prefix check and can get a 400 error. Return each response's complete `content` array in its original order.